Which headers does a hand-built Claude API request carry in Python when its API span should join your OpenTelemetry trace? Three are set directly: the API key from `os.environ["ANTHROPIC_API_KEY"]` as `x-api-key`, `2026-10-21` as `anthropic-version`, and `application/json` as `content-type`. The fourth, `traceparent`, identifies the active span and is not typed in; it is added to the same dict by the `inject` method of `TraceContextTextMapPropagator`.

```python
import os

from opentelemetry import trace
from opentelemetry.trace.propagation.tracecontext import TraceContextTextMapPropagator

with trace.get_tracer("my-service").start_as_current_span("raw_request"):
    headers = {
        "x-api-key": os.environ["ANTHROPIC_API_KEY"],
        "anthropic-version": "2026-10-21",
        "content-type": "application/json",
    }
    TraceContextTextMapPropagator().inject(headers)  # adds traceparent
```